**Q: Already know my workspace ID. Can `ant auth login` skip the browser screen that asks me to choose?**

Yes, add `--workspace-id`. By default, logging in to a named profile with the `ant` CLI (the Claude API's command-line tool) presents an organization and workspace picker in the browser. Passing the ID binds the profile straight to that workspace, and the picker doesn't appear.

```sh
# choose the organization and workspace in the browser
ant auth login --profile <name>

# bind directly, no picker
ant auth login --profile <name> --workspace-id wrkspc_01...
```

Replace `wrkspc_01...` with your full workspace ID. The resulting token is tied to one organization and that workspace, so Claude API calls made with the profile show only that workspace's resources.